Every quarter, a food bank's automation rotates the secrets that Claude uses for donor and volunteer systems. Most rotate fine, but one refuses both the edit and the fallback delete.

That credential is read-only. The Claude Tag API (in beta, for Claude Enterprise organizations only) can neither update nor delete a read-only credential in a Bundle, and either attempt returns status `400` with the code `credential_read_only`:

```text
the credential is read-only; it is changed in claude.ai
```

Retrying or switching from update to delete gets the same refusal, because the change has to be made in claude.ai. A practical design for the rotation job is to check `error.details.error_code`, skip the credential when the value is `credential_read_only`, and tell a person to handle it in claude.ai.